**Three Ways to Arrange Hooks in a Claude Code Plugin**

A hook is logic that Claude Code calls when a matching event occurs. The component-patterns reference of the plugin-structure skill, part of the plugin-dev plugin in anthropics/claude-plugins-official, describes three ways to organize hooks: monolithic configuration, event-based organization and purpose-based organization.

Monolithic configuration puts every hook definition in one file, `hooks/hooks.json`, keyed by event name. The scripts that the hooks run live in `hooks/scripts/`. In the outline below, each `[...]` stands for that event's hook definitions:

```json
{
  "PreToolUse": [...],
  "PostToolUse": [...],
  "Stop": [...],
  "SessionStart": [...]
}
```

The skill recommends this layout for 5-10 hooks total, simple hook logic and centralized configuration.

Event-based organization splits the definitions by event type, into files such as `pre-tool-use.json`, `post-tool-use.json` and `stop.json`, and `hooks.json` combines them. The combining has to be done by a build script, because Claude Code doesn't support file references like `${file:./pre-tool-use.json}` inside `hooks.json`. The skill suggests this pattern for 10+ hooks, for different teams managing different events, or for complex hook configurations.

Purpose-based organization keeps a single `hooks.json` and sorts the scripts instead. Under `hooks/scripts/`, subdirectories such as `security/`, `quality/` and `workflow/` gather scripts by the job they do: `check-credentials.sh` goes in `security/`, `lint-code.sh` in `quality/` and `notify-team.sh` in `workflow/`. The skill recommends it when there are many hook scripts, clear functional boundaries and team specialization.

The event-based pattern therefore divides the configuration files, while the purpose-based pattern leaves the configuration in one file and divides the scripts.